**A big folder that looks smaller than it is**

Beatriz, a photo archivist, uses an app that a volunteer built on the TypeScript Agent SDK to browse scans held on an MCP (Model Context Protocol) server. One folder holds far more images than the app displays, and nothing on screen says that entries are missing.

The listing comes from `ReadMcpResourceDirTool`, which can omit children when a directory is large. Its output type, `ReadMcpResourceDirOutput`, has an optional number called `leftOut` that says how many children were omitted, so the volunteer can add a line under the list:

```typescript
function footer(out: ReadMcpResourceDirOutput) {
  if (out.leftOut) {
    console.log(`${out.resources.length} shown, ${out.leftOut} more not listed`);
  }
}
```

The `leftOut` field requires Claude Code v2.1.339 or later. The SDK's patch number follows the Claude Code version it bundles, so the app needs Agent SDK v0.3.339 or newer.